**Three other destinations of enroll_in_sequence**

Besides sequences, cadences and flows, the enroll_in_sequence action in Common Room's contact-actions skill covers three destinations. A HubSpot workflow runs its own automation (property updates, tasks, emails), and Claude is told to describe it as that, not as an email send. A Salesloft AI email task is a RoomieAI email that the owner reviews and sends from Salesloft, so the rep does the sending. A Salesforce campaign can start the customer's own automation.